Structured outputs and strict tools change how an interrupted Claude Messages API stream is handled. The usual recovery method, capture-and-resume, saves the partial response and asks the model to continue from it in a new request. A stream that uses either feature is the exception to that method. If it's interrupted, don't continue from the partial output. Discard what was received and send the request again.